Claude accepts ten document types as uploads: PDF, DOCX, CSV, TXT, HTML, ODT, RTF, EPUB, JSON and XLSX. Nine of these formats carry no extra requirement. XLSX is the exception, because uploading an XLSX file works only when code execution and file creation is enabled in the account. Anyone planning to attach a spreadsheet in that format should check this setting first.